An architecture studio using a Claude-powered floor-plan reviewer already keeps its project files on AWS. It asks the vendor whether safety data can land in storage the studio owns, and adds that nobody on staff wants to look after an encryption key.

Both wishes are compatible with Enterprise Frontier Safeguards (EFS) on Claude Platform. A bucket that the customer holds can be in either of two places: Amazon S3 or Google Cloud Storage. The studio's AWS account points to Amazon S3. A customer-owned key is optional, so the studio can hold the bucket with a key of its own or without one.

A key of its own matters for a customer that needs to be able to revoke it, because whoever holds a key can revoke it for the traffic that uses it. The studio has no such need, so a bucket alone covers its request.